**Proving domain ownership without disrupting Claude users**

An administrator preparing single sign-on (SSO) for Claude may worry that early steps will lock colleagues out. Access for end users changes only when two conditions are met: SSO is set up, and it is explicitly enforced. The earlier step, in which the organization proves it owns the company domain so that SSO can later be configured for accounts on that domain, leaves existing users' access as it was. That step is called domain verification.